**Q: Output format of the EULER for Partner Managers plugin? I assumed plain text or Markdown.**

It is HTML. According to its Claude marketplace listing, EULER for Partner Managers produces self-contained HTML output styled with the EULER design system. The listing gives that description for the plugin as a whole, whose skills serve partner-relationship managers by generating a Quarterly Business Review, pre-meeting partner briefings, a whole-portfolio pulse and an approvals triage through the EULER MCP. Plain text and Markdown are not named as output formats in the listing.